Consider an agent that starts a server in the background, writes scratch data to `/tmp`, and saves results to `/workspace` during a long turn. After a sandbox switch, only the `/workspace` files remain, along with whatever the interrupted tool call left there. The server isn't restarted, the scratch data is gone, and so are any memory store changes not yet saved. In self-hosted Claude Managed Agents on Docker Compose and Kubernetes, such a switch comes from the 1-hour limit on a sandbox.